`CMA_WORKFLOWS__MAX_AGENTS_PER_RUN`, written as `workflows.max_agents_per_run` in the settings file, counts every agent that one dynamic workflow run starts on a self-hosted Claude Managed Agents server. It is a cumulative total for the run, with a default of `1000`. Asking for more agents than the limit allows ends the run in an error. The lowest accepted value is `1`. The highest depends on the server's `store.backend` setting: `10000` when it is `postgres`, and `2000` when it is `memory`.